**A script that prints a tool call and then ends**

If a Python script makes one Claude API request with a tool defined, its output can finish on a line such as `[tool_use] MUG-7` with no answer to the question. In Anthropic's inventory example on `claude-opus-5-6`, that is expected: the program stops at the first call. The fix is to repeat the request in a loop, executing each tool call and sending back what it produced. The loop learns when to finish from `response.stop_reason`:

```python
if response.stop_reason != "tool_use":
    break
```